Set once, then overwrite at each switch: that pattern yields the answering model for a Claude API stream in which the server-side fallback beta may move a refused request to another model. The app holds one variable for the whole stream and reads it at the end, unless the stop reason is `refusal`, which means that no model answered. Its starting value is `message.model` from the `message_start` event. Each replacement value is `to.model`, taken whenever a content block of type `fallback` starts.